A shared spreadsheet called "AI words" has been growing inside a company that sells scheduling software to dental labs. Whenever someone on the Claude integration team meets unfamiliar jargon, they add a row and a guessed definition. Several rows now contradict each other, and the developer who started the sheet is tired of refereeing.

Claude Platform already maintains this kind of reference. Its glossary covers key terms and concepts for working with Claude and language models, which takes in both Claude itself and the broader vocabulary of the field. The address is https://platform.claude.com/docs/en/about-claude/glossary.

The developer pins that link at the top of the team channel and asks colleagues to look a term up there before guessing. Teammates who want full lessons as well as definitions can take Anthropic's step-by-step courses on building with Claude at https://academy.claude.com/courses.